An infrastructure lead at a logistics company runs a Claude apps gateway that sends her developers' requests to Amazon Bedrock. Now and then a response takes a long time to begin, and developers stare at an empty screen. She wants a ceiling on that initial wait.

The gateway setting for this is `timeouts.upstream_ttfb_ms`. An upstream is a provider to which the gateway sends requests. Claude Code 2.1.295 (October 8, 2026) added support for the setting on the gateway's Bedrock, Vertex, Foundry and other cloud upstreams. A value that she sets limits how long a stream may take to start on such an upstream.

When a stream has not started within the limit, the request fails over or gets a 502. She should expect some slow starts to end as 502 errors once the value is set.